Most Connection settings of Claude Desktop on 3P (third-party) are badged as also working with the Admin Console, but several API key and token settings are listed without that badge. The AWS bearer token (`inferenceBedrockBearerToken`) has none, and neither does the AWS API key (`inferenceAnthropicAwsApiKey`). The same holds for the Claude API key (`inferenceAnthropicApiKey`) and the Gateway API key (`inferenceGatewayApiKey`). Unless a label in a key's entry says otherwise, such a key can be set in an MDM profile or the local configuration file, or returned from a bootstrap server.